**Q: Outline of AI Fluency for Scientists? What are the parts, in order?**

The Claude Academy course AI Fluency for Scientists (beta) is divided into six sections:

1. Lay the groundwork
2. Give AI the context and goals it needs
3. Build good habits for working with AI
4. Learn to work agentically
5. Find the edge of Claude's evolving capabilities
6. Set benchmarks for the progress that matters to you

The course as a whole has 40 lessons and takes about 3 hours. Its opening lesson, "Set a daily reminder," belongs to Lay the groundwork.